**Glossary: Terms in Statements About Claude for Financial Advisors**

These terms appear in statements that Anthropic quotes on its page for Claude for Financial Advisors, its offering for financial advisory teams.

**CFP and CRM.** A CFP is a Certified Financial Planner, and a CRM is a customer relationship management system. One customer used both terms: "I don't want my CFPs spending hours every week laboring over CRM updates and task assignments."

**Private markets.** iCapital describes these as becoming a larger part of client portfolios. The company says it pairs a comprehensive marketplace with the data and infrastructure for managing specialized investments, and that connecting this data through Claude helps turn investment intelligence into actionable insights.

**RIA.** The abbreviation stands for registered investment advisor. Schwab says its collaboration with Anthropic reflects a commitment to helping RIAs use innovation inside the tools they already use, which it says makes serving clients and scaling a practice easier.

**Stack.** This word means the set of software systems that a firm uses. The customer quoted under "CFP and CRM" said Claude for Financial Advisors was the first thing they had seen that sits on top of the whole stack and does that administrative work across it, with the compliance controls they need built in.

**System of record.** Wealth.com applies this phrase to itself, saying advisors already trust it in that role for the estate and tax positions their clients actually have. Inside Claude, Wealth.com says, the record can answer questions directly, and each figure traces back to the document that produced it.